A platform team that wants to deploy Anthropic's sector-research agent through `POST /v1/agents`, rather than have analysts install it as a Cowork plugin, uses the Managed Agent cookbook in the anthropics/financial-services repository. Both surfaces are built from one shared source, so the deployed agent and the plugin are the same agent with the same skills. The cookbook directory and the Cowork plugin both carry the name `market-researcher`.